**My agent calls an MCP server that needs credentials. How do I supply those to a Claude Managed Agents session?**

Use the optional `vault_ids` array when creating the session. Vaults hold credentials, and their IDs begin with `vlt_`. They supply two things: MCP credentials with auto-refresh, and `environment_variable` secrets, which are substituted at egress. In the TypeScript SDK, with `vaultId` holding a `vlt_` ID:

```ts
const session = await client.beta.sessions.create({
  agent: agent.id,
  environment_id: environmentId,
  vault_ids: [vaultId],
});
```

The field is an array, so it takes a list of vault IDs. It is also create-only: a session update request that sets `vault_ids` is rejected, so include the vaults in the create call.